**Can my migration Skill just say "migrate the database carefully"?** *Claude is smart, so I'd rather let it pick sensible flags.*

A database migration is the wrong place for that trust. It is a low-freedom task, where the Agent Skill dictates the exact action. Picture Claude as a robot on a narrow bridge with cliffs on both sides: only one way forward is safe. Write this in `SKILL.md`:

````markdown
## Database migration

Run exactly this script:

```bash
python scripts/migrate.py --verify --backup
```

Do not modify the command or add additional flags.
````

The closing line is the guardrail, since it rules out both edits and extra flags. Use this style when operations are fragile and error-prone, when consistency is critical, or when a specific sequence must be followed.